**Q: My liquid handler log lists pickups and drop-offs as separate rows. How do I decide which ones belong together when building Allotrope measurements?**

Match them by probe number. For Allotrope Simple Model (ASM) output, where a liquid handler measurement is one complete transfer, the field classification guide in the instrument-data-to-allotrope skill of Anthropic's Bio-Research plugin gives five pairing steps:

1. Match aspirate and dispense operations by probe number.
2. Create one measurement per matched pair.
3. Use `source_*` fields for the aspirate location.
4. Use `destination_*` fields for the dispense location.
5. Include both `aspiration volume` and `transfer volume`.

In the guide's example, the location fields appear in `sample document` under names such as `source well location identifier` and `destination well location identifier`.